Priya, a paralegal, opens Claude Desktop and sees that her IT team has added a connection to the firm's file storage service. She wonders whether she has to ask someone for a key and paste it in.

She doesn't. The connection is a remote managed MCP server, meaning a server that an administrator has added to Claude Desktop for the organization, and it uses OAuth. For such servers, Claude Desktop signs each user in through the browser. Priya clicks **Add** or **Connect** and signs in to the server's identity provider, which is the OAuth service that the server's vendor runs, for example Google or Box. Claude Desktop then stores the resulting token encrypted on her device. Each of her colleagues goes through the same browser sign-in.